**Q: Isn't the re:Invent long-horizon coding agent demo hardcoded to build the Canopy app?**

No, `canopy` is only the default. In the archived anthropics/riv2025-long-horizon-coding-agent-demo repository, a setting named `PROJECT_NAME` selects which project the agent builds. It is set in the Makefile, where it defaults to `canopy`, and is passed as an environment variable through Bedrock AgentCore to the container.

Inside the container, the orchestrator `bedrock_entrypoint.py` reads it like this:

```python
os.environ.get("PROJECT_NAME", "canopy")
```

It then passes `--project {project_name}` to `claude_code.py`, the script that runs the agent session. The `canopy` default therefore appears twice: once in the Makefile and again as the fallback in the entrypoint when the variable is absent.